**How to start a new semester in the legal-clinic plugin**

These steps apply to the legal-clinic plugin for law school clinics, published in Anthropic's anthropics/claude-for-legal repository. They use its customize skill, which adjusts a saved clinic profile.

1. **Make sure setup is complete.** The skill reads `~/.claude/plugins/config/claude-for-legal/legal-clinic/CLAUDE.md`. If the file does not exist, or if `[PLACEHOLDER]` values remain in it, Claude is told to point you to `/legal-clinic:cold-start-interview` before anything else, because customize only adjusts a profile that is already in place.

2. **Invoke the skill.** Run `/legal-clinic:customize`. The argument can be a section name or your own description of the change. "New semester" is one of the requests the skill is designed for, along with "change my [thing]", "add a practice area", "update my config" and "customize".

3. **Go to the Semester section.** It holds the current semester, active students, rollover rules and the handoff memo format.

4. **Flag continuing matters.** The skill gives Claude this explanation of a rollover: "I'll archive the prior semester's active cases, carry forward matters you flag as continuing, and prompt the incoming students through `/ramp`."

5. **Confirm.** Claude writes the change to the config after you agree.

6. **Retire a practice area as a separate change, if needed.** The skill instructs Claude never to delete a section. A request to drop a practice area gets an offer to mark it `[Archived]`, which leaves the case history accessible and hides that template from `/client-intake` routing.